**`/zra/deals` endpoints (Zoom Revenue Accelerator API)**

`/zra/deals` is the root of the four current Deals endpoints in the Zoom Revenue Accelerator API. `GET /zra/deals` lists deals (`listAllDeals`), and `GET /zra/deals/{dealId}` gets deal information (`getDealDetail`). On `/zra/deals/{dealId}/activities`, GET returns deal activities and DELETE deletes an activity from the deal (`DeleteActivityFromDeal`). The operation ID for getting activities is spelled `geAllActivitiesFromDeal`, with no "t" after "ge", in the Zoom plugin's inventory in anthropics/knowledge-work-plugins.